A tool function is a plain function that you write for Claude, in Python in the case of the Claude with Amazon Bedrock course. It is executed when Claude decides it needs additional information to help the user. The function's result goes to Claude, which uses it to formulate a response. A function that returns the current date and time is one simple example of a tool function.